**Q: I figured the outreach-composer skill in Anthropic's Small Business plugin prints all four emails in full for review. Is that how it works?**

Not by default. The skill's output template shows only Message 1 in full, with its subject and body. That is the message that sends immediately. Messages 2–4 are summarized in a table with four columns, and they fall on days +4, +11 and +21:

```
| # | Day | Subject | Angle |
|---|---|---|---|
| 2 | +4 | <subject> | <one line> |
| 3 | +11 | <subject> | <one line> |
| 4 | +21 | <subject> | <one line> |
```

The Angle column holds a one-line description of each follow-up's approach. You can still read everything, because the full text of messages 2–4 is available on request.